To keep requests tidy, the developer of a lawn care scheduler wrote a cleanup step that drops any blank item from the conversation before resending it. The step also removes an empty-looking entry that came with Claude's weather lookup.

That entry is the `thinking` block, and the cleanup must leave it in place. During tool use with the Claude Messages API, the thinking block from Claude's response goes back in the `assistant` message together with the `tool_use` block, which is the tool call itself. It is still required when its `thinking` text is empty.

```json
{
  "role": "assistant",
  "content": [
    { "type": "thinking", "thinking": "", "signature": "EosnCkYICxIMMb3L" },
    {
      "type": "tool_use",
      "id": "toolu_01T1x1fJ34qAmk2tNTrN7Up6",
      "name": "get_weather",
      "input": { "city": "San Francisco" }
    }
  ]
}
```

The scheduler gets this shape by copying the first response's `content` array into the second request as the assistant message.